`BetaTelemetryDestinationWorkspace` is the object that the Claude API's beta Add a Telemetry Destination Workspace endpoint returns. It represents a workspace on a telemetry destination's workspace list. An example 200 response has four fields, `created_at`, `telemetry_destination_id`, `type` and `workspace_id`, and `type` has the value `"telemetry_destination_workspace"`:

```json
{
  "created_at": "2019-12-27T18:11:19.117Z",
  "telemetry_destination_id": "telemetry_destination_id",
  "type": "telemetry_destination_workspace",
  "workspace_id": "workspace_id"
}
```